**A background job of ours reuses one big Claude system prompt roughly every 40 minutes. How do I ask for a one-hour cache lifetime from Ruby? Seconds, like `ttl: 3600`?**

Write it as the string `"1h"`. In the Anthropic Ruby SDK, the one-hour time to live (TTL) for a prompt cache entry is requested by adding `ttl: "1h"` to the `cache_control` hash, while `type` stays `"ephemeral"`:

```ruby
message = client.messages.create(
  model: :"claude-opus-5-6",
  max_tokens: 16000,
  system_: [
    { type: "text", text: long_system_prompt,
      cache_control: { type: "ephemeral", ttl: "1h" } }
  ],
  messages: [{ role: "user", content: "Summarize the key points" }]
)
```

On a later run, `message.usage.cache_read_input_tokens` shows whether the job hit the cache.